A proposal touching how the Model Context Protocol (MCP) behaves at runtime belongs with the Core Maintainers and other working groups, since they own the runtime-related parts of the protocol specification. One group that has explicitly placed these aspects out of its scope is the team behind the official server catalog, the MCP Registry Working Group.